Work that runs across several Claude Code sessions needs a way to keep track of which tasks are open, what was decided and what comes next. The Claude marketplace lists a plugin made for this purpose, called Baton. It provides persistent memory, meaning that these three kinds of information outlast the session in which they arose and are still there when a later session begins.